A developer on a fleet-maintenance dashboard sees the same exception each time the renewal job reaches one customer, and is tempted to catch it and retry.

The job uses Anthropic's refresh sample for Linked billing in Claude Platform OAuth (beta). Its Python function `refresh_connection()` fails with `RefreshOnHoldError` (`RefreshOnHoldException` in C#, Java and PHP) when a refresh token must not be sent again, and on every later call for that customer. Don't catch it to try again. Read the stored record, which keeps these fields:

```python
on_hold: bool = False  # True: the refresh token might have been used
hold_reason: str | None = None  # "lost" or "invalid_grant"
```

A failed write to your secret store is handled separately. The sample tries the write again and doesn't refresh again. When only the write failed, the error's `new_tokens` holds the tokens to store.